A monitoring dashboard that counts sessions in the `rescheduling` status always shows zero against a self-hosted Claude Managed Agents server, even while retries are happening. Retrying sessions remain `running` there. To detect them, read session events and check `retry_status` (`RetryStatus` in C# and Go, `retryStatus` in Java and PHP) for the type `retrying`. The events that carry this field are `session.error` events.